**Answering a tool error with a `failed` result**

The `failed` tool result tells Claude that a call has ended. In an async tool loop on the Claude Messages API, where slow calls are first answered with `status: "running"` and completed later, it is the right answer in two error cases: a quick custom tool fails, or a slow tool can't start. The sample Python loop handles both, so the error never ends the loop. The programs in the tutorial "Build an async tool loop" leave this handling to you for your own tools.